**Why `/mcp` and capital letters don't belong in a tunnel route**

A value such as `http://docs-mcp.example.corp:8080/mcp` breaks the rules for a Claude Enterprise MCP tunnel, because it ends in a path. Only scheme, host, and port are allowed, in the form `scheme://host:port`; this value is the route's internal URL. Likewise `Docs_MCP` is not a valid label, since a route name takes lowercase letters, digits, and hyphens only. Choosing `https://` adds a requirement: `include_system_cas` or a mounted `ca_file` in the proxy settings. Every tunnel stack needs one route at minimum.